**Did the Claude Code variables change when Vertex AI became Agent Platform?**

We're building an LLM gateway for Google Cloud, and I keep hunting for an "agent platform" environment variable in Claude Code. Was `VERTEX` retired?

It wasn't. Google Cloud's Claude endpoint is now called Agent Platform (formerly Vertex AI), but the variable names still say `VERTEX`. To select the rawPredict format, set `ANTHROPIC_VERTEX_BASE_URL` along with `CLAUDE_CODE_USE_VERTEX=1`.

Claude Code then calls `:rawPredict` and `:streamRawPredict`. The token-counting method, `count-tokens:rawPredict`, is optional. Your gateway must leave three things unchanged when forwarding: the `anthropic-beta` request header, the `anthropic-version` request header, and the `anthropic_version` field in the request body. Note the spelling, with hyphens for the headers and an underscore for the body field.